**`name`, `description` and `input_schema`: the parts of a Claude API client tool**

These three fields make up each tool definition in the top-level `tools` parameter of a Claude Messages API request. A client tool is one that your own code runs when Claude calls it.

| Field | Content |
| --- | --- |
| `name` | The tool's name, which must match the regex `^[a-zA-Z0-9_-]{1,128}$` |
| `description` | Detailed plain text covering what the tool does, when it should be used and how it behaves |
| `input_schema` | A JSON Schema object that defines the parameters the tool expects |